**Preventing an opaque flash when an MCP App loads in Claude**

The first paint of a widget occurs before its script runs, so a `color-scheme` set from JavaScript arrives too late for it and an opaque backdrop can flash. The SDK helper `applyDocumentTheme` from `@modelcontextprotocol/ext-apps` sets `color-scheme` at runtime, once the script executes. Covering the earlier moment is the job of the static tag `<meta name="color-scheme" content="light dark" />`, which an MCP App should keep in its document head in addition to calling the helper.